**The result says nothing is queued, so why did another turn start?**

*My chat UI, built on the TypeScript Agent SDK, shows "idle" whenever `queued_turn_count` is `0`. Sometimes Claude Code then runs another turn anyway. Is that a bug?*

That behavior is expected. `queued_turn_count` on `SDKResultMessage` covers one category of message: those you sent with `origin: { kind: "human" }` that were still waiting in the command queue at the moment Claude Code produced the result.

Two things are left out of the count. Messages you sent without that `origin` aren't included, and task notifications aren't either. A turn can therefore still follow a result that reports `0`. Read the value as "no human-origin messages are waiting", and don't treat it as proof that the session is finished. The field requires Agent SDK v0.3.242 or later.